# Design note: who may do what in Claude Code 2.1.359

Four changes in Claude Code 2.1.359 (January 5, 2027) adjusted the permissions and tools that sessions and subagents receive. A subagent is an agent that a session starts for part of its work.

**Messaging from restricted sessions.** Sessions launched with `--restricted` were changed to message only their own subagents and teammates, except from cloud sessions. A design that needs wider messaging has to name SendMessage in `--tools`.

**Permission updates from outside code.** Hooks, SDK hosts and `--permission-prompt-tool` can all supply `updatedPermissions`. The release changed Claude Code to skip any allow rule there that met two conditions together: it had no `ruleContent`, and it carried unrecognized fields. Integrations should not count on such a rule to grant anything.

**Subagent tools.** Two rules moved. Task-tracking tools became tied to the subagent's own model, where the session's model had decided before. For a subagent that uses the organization's MCP server in place of its own, a `tools` list naming some of that server's tools began to act as a limit, confining the subagent to those tools. Authors of such lists need to name every tool from that server that the subagent should call.

**The starting mode of `/autofix-pr`.** The command was changed to open its cloud session in auto mode. The exception is when auto mode is turned off.